Speed does not excuse skipping the groundwork when a teacher asks to preview a tiered lesson. Standards grounding (Step 2, with all of its Knowledge Graph calls) and the differentiation rules (Step 3) both come first, and omitting the grounding is labeled a critical failure. What the teacher then sees exists purely as text in the chat, since no documents are produced until approval arrives and Step 5 runs in that same turn. These conditions define the quick draft in k12-lesson-differentiation, a skill in the anthropics/k12-teacher-skills repository.